**Three uncapped apps and one $100 USD setting**

If a customer has three linked apps without individual caps and one fallback amount of $100 USD, each app gets the whole $100 USD rather than a share of it. A fourth app joins them once its own cap is cleared by clicking the app, **Edit spend cap** and **Remove cap**. With no fallback in place, a cleared app has no cap. This fallback is the default cap in Linked billing (Claude Platform beta), configured on the Linked platforms page under **Default spend cap** with **Set default** or **Edit**.